**When plugin changes stay pending after closing `/plugin`**

Changes you make in Claude Code's `/plugin` panel usually need no extra step, because closing the panel triggers an automatic `/reload-plugins`. Sometimes you get a warning instead and the changes aren't applied. That happens when reloading would invalidate the prompt cache. If you want the pending changes to take effect anyway, run the command yourself in the session with its force flag: `/reload-plugins --force`.